**Cowork sessions moving into and out of projects**

Moving a Cowork session to a project is reflected in the Claude Compliance API activity feed (`GET /v1/compliance/activities`) by an entry whose `claude_project_id` holds the destination project's tagged ID, for example "claude_proj_01HX...". Taking a session out of its project yields an entry without that field. In both cases the session is identified by `cowork_session_id`, a tagged ID of the form "sess_01HX...". Updates to Cowork sessions, these moves among them, are logged under the type `cowork_session_updated`.